The creating credential of a scheduled deployment, an agent run at set times on a self-hosted Claude Managed Agents server, fixes what every run can access. There are two cases:

* **A person's sign-in:** runs act as that person and get the default access of the `user` role. An administrator's sign-in is no exception.
* **The server API key:** runs have an administrator's access, and replacing the key doesn't stop them.